**Q: How do I turn off `/ship` in Claude Code?**

Set the environment variable `CLAUDE_CODE_DISABLE_SHIP` to `1`. Despite its name, it covers two commands: both `/ship` and `/steward` are turned off. It requires Claude Code v2.1.331 or later.

For a single terminal session, run `export CLAUDE_CODE_DISABLE_SHIP=1` before `claude`. To apply it every time `claude` runs, add it under the `env` key of a settings file such as `~/.claude/settings.json`:

```json
{
  "env": {
    "CLAUDE_CODE_DISABLE_SHIP": "1"
  }
}
```

If you later remove the entry from the file, the removal takes effect the next time you launch `claude`.